Two Claude Tag participation options are less absolute than their claude.ai labels. The option that opens a thread session under each new top-level message from a workspace member skips some messages; it's `thread`, labeled **Start a thread session for every top-level message**. The option labeled **Only when @-mentioned** still allows unmentioned replies in a thread Claude is already part of, and to a person's messages in a code channel (one started from another channel); it's written `{"type": "mention_only"}`. Both are among the four modes of `reply_mode` in the Claude Tag API, a beta for Claude Enterprise organizations only.